Nadia is moving a warehouse application to a newer version of the same framework, and two sibling services use its shared classes. She wants to know what could hold up the upgrade.

In the code-modernization plugin's modernize-preflight command, the `uplift` verdict needs Check 3, the build toolchain check, green for the target version. For a version bump it asks three more questions. First, is the old version's runtime present too? Both present allows a true dual run; target-only degrades equivalence to recorded outputs. Second, is the ecosystem's migration tool installed (`upgrade-assistant`, OpenRewrite, `pyupgrade`, `ng`)? Missing is Ready-with-gaps, with a Claude-derived-only delta catalog. Third, did Check 6 find inbound consumers outside the folder?

Nadia's siblings make that last one Ready-with-gaps, the gap that matters most. `brief` must give each shared node an explicit transition decision, and `uplift` will not migrate a shared node in place without one.